**Q: I'm new to this. The example Claude Code plugin I looked at had skills, commands, agents, hooks, an MCP server and an LSP server. Do I have to fill in all of those before mine counts as a plugin?**

No. A Claude Code plugin is assembled from components, and no component type is mandatory. An example that contains every kind is only showing where each one lives and what shape its file takes. Include the ones your plugin needs and skip the rest. A plugin that exists to review pull requests might hold one skill at `skills/review/SKILL.md` and have no agents, hooks or servers at all. When you add a component later, check its file with `claude plugin validate .` from the plugin directory, then run `/reload-plugins` or open a new session.